`anthropic.ToolUnionParam` is the wrapper that carries a tool definition into a request in the Anthropic Go SDK. Its `OfTool` field takes a pointer to an `anthropic.ToolParam`, the struct holding the tool's `Name`, `Description` (set with `anthropic.String`) and `InputSchema`. A slice of these wrappers is assigned to `Tools` in `anthropic.MessageNewParams`.

```go
toolParam := anthropic.ToolParam{
	Name:        "get_coordinates",
	Description: anthropic.String("Accepts a place as an address, then returns the latitude and longitude coordinates."),
	InputSchema: GetCoordinatesInputSchema, // an anthropic.ToolInputSchemaParam
}
tools := []anthropic.ToolUnionParam{{OfTool: &toolParam}}
```